# One person's path through connector sign-up with Claude, moment by moment

Priya has never used a time-tracking product called Tally, so she has no account there. She finds Tally's connector in Claude and adds it. Tally supports sign-up from its connector, so she can create her account with Claude as part of adding it. The feature belongs to signing in with Claude, a Beta Service. It is prerelease software, its endpoints, parameters and behavior can change, and it might not be suitable for production use.

**The dialog box.** Claude offers two choices, and Priya clicks **Continue with Claude**.

**Claude's request.** Her browser arrives at Tally's authorization server:

```text
https://auth.example.com/authorize?response_type=code&client_id=CLAUDE_CLIENT_ID&...&idp_hint=claude
```

`CLAUDE_CLIENT_ID` is the client ID that Tally's server uses for Claude. The final parameter tells Tally to sign Priya in with Claude and skip its login form. Had she clicked **Use a different login**, `idp_hint=claude` would be missing.

**The inner request.** Claude is asking Tally for access to Priya's account, but Tally doesn't yet know who she is. While Claude's request is still open, Tally sends its own sign-in request to `auth.claude.com` with exactly that question.

**The first consent.** Priya sees Claude's approval page and approves Tally's sign-in request there.

**The second consent.** Tally shows its permission screen, where a person allows an OAuth client (here, Claude) to access their Tally account. This page belongs to Tally, not to Claude, and having it was a prerequisite before Tally's developers began building the flow.